**Suggesting a plugin to projects that use your SDK**

An SDK publisher may want Claude Code to suggest its plugin after Claude reads a `package.json` listing the SDK's npm package as a dependency. One regular expression has to find the manifest on paths with either separator, which `[/\\\\]` handles, and with a literal dot, written `\\.`. Another finds the quoted package name followed by a colon. Regex backslashes appear twice because the strings are JSON. The pair belongs in the `manifestDeps` signal of the plugin's `marketplace.json` entry, with `<SDK_PACKAGE>` replaced by the package's name:

```json
"relevance": { "signals": { "manifestDeps": [ { "file": "[/\\\\]package\\.json$", "pattern": "\"<SDK_PACKAGE>\"\\s*:" } ] } }
```